"Where do I click?" asks the solo founder of a dog training tips app, who wants model calls from one workspace limited to certain locations without touching the code.

The Claude Console exposes the workspace's inference geo settings, part of data residency: which geographies are allowed for model inference, and which one applies when a request doesn't specify `inference_geo`.

1. Open `platform.claude.com/data-controls/residency`. If the **Data controls** page appears instead, look for its **Data residency** section.
2. Choose the workspace from the dropdown beside the **Data residency** heading.
3. Under **Inference geo**, pick values in the **Allowed** and **Default** dropdowns. The default must be one of the allowed geos.
4. Click **Save**, then **Confirm**.

Menus that are missing or disabled can mean the user's role doesn't permit the change, and an organization admin should be asked to make it.